**Who gives the final go-ahead before eligible customers' Claude requests start flowing through our ZDR account on Amazon Bedrock? I figured seeing `enabled` in the AWS CLI was it.**

An `enabled` status means that the AWS account is opted in to the program, and two steps remain after it. You check your models and set the retention mode, and then you ask your Anthropic account team to confirm that zero data retention (ZDR) is on. That confirmation is the go-ahead. Once you have it, move the traffic of eligible end customers into the account, sending each one's user profile ID in the request body. The same gate applies to communication: don't tell end customers that ZDR applies before then.